Procurement at a car-rental chain hasn't settled where its booking assistant will run. Today the assistant asks for availability at four branches in one reply, and the lead developer worries that a different hosting platform would force one lookup per turn.

That behavior is parallel tool use: one Claude response containing several `tool_use` blocks, each a request to run a tool. Through the Messages API, its status is Available for all models on each of these platforms:

- Claude API
- Claude Platform on AWS
- Amazon Bedrock
- Amazon Bedrock (bedrock-runtime)
- Claude Models on Google Cloud (Anthropic managed)
- Claude Models on Google Cloud (Google managed)
- Microsoft Foundry

It is on by default in the Messages API, so nothing has to be enabled after a move. On any of the seven platforms, the assistant keeps sending all `tool_result` blocks for a turn back in one user message.